**I'm new to the Zoom Windows Meeting SDK. My callback gets a frame pointer, but how do I get the size and the pixel data out of it?**

The frame is a `YUVRawDataI420*`, and it has a method for each dimension and each plane. `GetStreamWidth()` and `GetStreamHeight()` return the dimensions. `GetYBuffer()` points to the brightness plane, `GetUBuffer()` to the blue-difference color plane, and `GetVBuffer()` to the red-difference color plane. The Zoom plugin's raw video capture guide reads them like this:

```cpp
void ProcessFrame(YUVRawDataI420* data) {
    int width = data->GetStreamWidth();    // e.g., 1920
    int height = data->GetStreamHeight();  // e.g., 1080

    const char* yBuffer = data->GetYBuffer();  // Brightness
    const char* uBuffer = data->GetUBuffer();  // Blue-difference
    const char* vBuffer = data->GetVBuffer();  // Red-difference
}
```